"Stage it?" are the closing words of the sample payroll run sheet in Anthropic's Small Business plugin. Just before them comes a compact restatement of the run: how many people are being paid, how many hours, how much cash leaves, on which pay date, and how many flags remain open. The payroll-prep skill calls this the approval question, places it at the very end of the sheet, and requires it to be framed as a total and a date.